**Scope of a `blocked_domains` list**

A `blocked_domains` list on web search or web fetch in Claude Managed Agents (beta) covers the hosts it names and their subdomains, and no other host. Web archives, caches, mirrors and related domains that are not listed can still deliver the same content to the agent. For that reason the list should not be relied on for security. Use `allowed_domains` and name the hosts you trust.